`profiles.<p>.agents` is a setting in the openshell-policy reference (anthropics/claude-quickstarts) that lists which Claude Managed Agents agents may run under a profile. A profile, which has its own `policy.yaml`, belongs to an environment, and the operator maps environments to profiles. Together these hold a session creator from picking a wider profile. When `agents` is empty, any agent sent to that environment runs under its profile.